**Inserting a reminder into the middle of history**

An assistant on Claude Sonnet 5.6 slips a short reminder between turns 2 and 3 without touching any existing text. The thinking blocks after that spot become invalid anyway, since inserting an earlier message counts as a change regardless of its role. Moving, deleting, or editing one has the same effect, and so does altering one word of a tool description or the text ahead of a thinking block in its own message. Appending the reminder at the end avoids failing this test, the prefix check.